Two engineers on a support-ticket router disagree about cutting Claude costs. One wants to pick the best model at default settings and then turn down how hard it works. The other wants to test every combination.

Both plans have a flaw. The setting in question is effort, which runs from low to high. The cheapest configuration is frequently a stronger model at lower effort, and a procedure that fixes the model at default effort and then tunes effort cannot see it. A full factorial grid does find it, but only by paying for every cell, most of them in the expensive corner.

The better approach treats model × effort as one surface and searches it with a staircase walk. That is a monotone path from the top-left cell (strongest tier, low effort) along the edge of the cells that meet the router's quality floor.